A ski resort's chat assistant runs on a Go backend that already has a function for fetching snow depth. The developer wants Claude to be able to call it and needs to wrap it in something the SDK understands.

In the Anthropic Go SDK's beta tool runner, `toolrunner.NewBetaToolFromJSONSchema` takes a name, a description and a handler, and returns the tool along with an error:

```go
type SnowInput struct {
    Slope string `json:"slope" jsonschema:"required,description=The slope name"`
}

snowTool, err := toolrunner.NewBetaToolFromJSONSchema(
    "get_snow_depth",
    "Get current snow depth for a slope",
    func(ctx context.Context, input SnowInput) (anthropic.BetaToolResultBlockParamContentUnion, error) {
        return anthropic.BetaToolResultBlockParamContentUnion{
            OfText: &anthropic.BetaTextBlockParam{Text: snowDepth(input.Slope)},
        }, nil
    },
)
if err != nil {
    log.Fatal(err)
}
```

Here `snowDepth` is the resort's own function returning a string. The handler receives a context and the tagged struct, whose `jsonschema` tags produce the input schema. It returns an `anthropic.BetaToolResultBlockParamContentUnion` and an error. Check `err` from the constructor before using the tool.